**Technical Setup: the first phase of a Claude Enterprise deployment**

A Claude Enterprise deployment runs in four phases: Technical Setup, Change Management & Launch, Enablement & Training, and Scaling Adoption. The technical configuration belongs at the front and should be finished before Claude is launched to the organization.

Much of this phase concerns identity. For single sign-on (SSO), Claude Enterprise works with two protocols, SAML 2.0 and OIDC (OpenID Connect). The steps have a fixed order. Domain verification comes first, because SSO can't be configured until the organization's domain is verified. Next, SSO is tested with a small pilot group ahead of any broad rollout. Once the configuration is validated, administrators enforce SSO so that all access requires it.

User provisioning, the way people get their accounts, has three methods. SCIM (System for Cross-domain Identity Management) is the recommended one, and it syncs users automatically from the identity provider (IdP). Just-in-Time (JIT) provisioning creates a user at that person's first SSO login, which is simple to set up but gives less control over access. Manual provisioning relies on invitations that admins manage in the Admin Console, and it is best for small, controlled pilots.

A pre-launch checklist closes the phase with nine items:

1. Review the important considerations before setting up identity management.
2. Verify the domain, then configure and test SSO.
3. Configure user provisioning.
4. Complete a security review with the IT and information security teams.
5. Document data retention policies.
6. Configure Compliance API and Audit log access.
7. Set up Connectors.
8. Assign admin roles.
9. Complete Claude Code seat configuration.